**Model pinning variables for Claude Code on cloud providers**

The four `ANTHROPIC_DEFAULT_*_MODEL` variables pin specific model versions for Claude Code:

- `ANTHROPIC_DEFAULT_FABLE_MODEL`
- `ANTHROPIC_DEFAULT_OPUS_MODEL`
- `ANTHROPIC_DEFAULT_SONNET_MODEL`
- `ANTHROPIC_DEFAULT_HAIKU_MODEL`

Set them when you deploy through Amazon Bedrock, Google Cloud's Agent Platform, Microsoft Foundry, or Claude Platform on AWS. With versions pinned, the organization controls when its users move to a new model.